Calling one Model Context Protocol (MCP) tool twice with identical inputs can produce results with different schemas. The difference can appear from one call to the next, over time, or between clients, because client implementations are given no guarantee that a tool's result type is stable. This gap was recorded on 2026-11-11 in the MCP Core Primitives Working Group charter, under the heading tool result stability.